**Keeping Microsoft 365 write access current as people change**

A group can't be the target when an organization grants write scopes to selected users of the remote Microsoft 365 connector for Claude Desktop on 3P. Every person who is given write actions needs a grant created for them, and every person who loses write actions needs theirs deleted through Microsoft Graph or PowerShell. A script is the recommended way to handle these changes, because the underlying object applies to one account only: the per-user consent grant in Microsoft Entra.